**Sending assembled image and text blocks to Claude from Python**

Once image and text content blocks are gathered into a list of messages, one SDK call delivers them to Claude and returns the response. The Claude Cookbook's May 8, 2024 vision notebook names that list `message_list`, passes it as `messages`, sets `max_tokens` to 2048 and selects `claude-opus-5-5` through a `MODEL_NAME` constant. The method that takes these arguments is `client.messages.create` on an `Anthropic` client from the Python SDK. Filter the reply by block type, since a thinking block can come first. Here `image_b64` is a base64-encoded PNG.

```python
from anthropic import Anthropic

client = Anthropic()
MODEL_NAME = "claude-opus-5-5"

def get_response_text(response):
    return "".join(block.text for block in response.content if block.type == "text")

message_list = [
    {
        "role": "user",
        "content": [
            {"type": "image", "source": {"type": "base64", "media_type": "image/png", "data": image_b64}},
            {"type": "text", "text": "Output the name of the restaurant and the total."},
        ],
    }
]

response = client.messages.create(model=MODEL_NAME, max_tokens=2048, messages=message_list)
print(get_response_text(response))
```